**Q: What exactly does `acceptEdits` auto-approve in the Claude Agent SDK, and where?**

The `acceptEdits` permission mode auto-approves two groups of operations. The first is file edits made with the Edit, Write, and NotebookEdit tools. The second is these filesystem commands: `mkdir`, `touch`, `rm`, `rmdir`, `mv`, `cp`, and `sed`.

Both groups are approved only for paths inside the working directory or a directory you add. You add a directory with `add_dirs` in the Python SDK and with `additionalDirectories` in the TypeScript SDK. Even inside that scope, writes to protected paths, `rm` or `rmdir` removals of recognized critical paths, and some forms of `touch` aren't auto-approved.